A Console Admin API key or a token with the `org:admin` scope gives a program the means to manage a Claude Console organization (`platform.claude.com`), and each of the two reaches the whole organization. An organization is a precondition. An individual Console account can't create an Admin API key, so its owner has to set up an organization before using the Admin API, the API for members, invites and workspaces.